**`ClaudeSDKClient`: running a custom slash command (Claude Agent SDK, Python)**

`ClaudeSDKClient` runs a custom slash command, a prompt template stored in `.claude/commands/`, when the command is sent as the query text. When `setting_sources` is set, the list must include `"project"` or those commands do not load.

```python
from claude_agent_sdk import ClaudeAgentOptions, ClaudeSDKClient

MODEL = "claude-opus-5-5"
messages = []

async with ClaudeSDKClient(
    options=ClaudeAgentOptions(
        model=MODEL,
        cwd="chief_of_staff_agent",
        setting_sources=["project"],
    )
) as agent:
    await agent.query("/slash-command-test this is a test")
    async for msg in agent.receive_response():
        messages.append(msg)
```

Here the query expands into the prompt defined in `.claude/commands/slash-command-test.md`.